The mcp-integration skill of the plugin-dev toolkit, in the anthropics/claude-plugins-official GitHub repository, includes a reference file titled "MCP Authentication Patterns". It explains how Model Context Protocol (MCP) servers in Claude Code plugins authenticate. Its methods are automatic OAuth, token-based authentication (Bearer tokens, API keys and custom headers), environment variables for stdio servers, and dynamic headers produced by a helper script. Plugin authors are told to choose the method that best matches their use case and security requirements.